**Reference card: exception names and status codes for federated authentication**

With Workload Identity Federation (WIF), the Anthropic SDKs call `POST /v1/oauth/token` to exchange an identity provider's JWT for a short-lived token. The endpoint's errors follow the standard API error shape, and each SDK wraps a failure in its own type.

| SDK | Exchange failure type | Request ID given? |
| --- | --- | --- |
| Default name | `WorkloadIdentityError` | Yes |
| Ruby | `Anthropic::Credentials::WorkloadIdentityError` | Yes |
| Go | `error` | Yes |
| Java | `UnexpectedStatusCodeException` | Yes |
| C# | `WorkloadIdentityException` | No |
| PHP | `OAuthException` | No |

All of them give the HTTP status and the response body's error details. Where a request ID is given, look for it on the error, in the exception's response headers, or in the error's message.

**`400 invalid_request_error` from the exchange.** The request itself is faulty: a required field is absent, `federation_rule_id` is malformed, or `workspace_id` is neither a well-formed `wrkspc_...` ID nor the literal `default` (which is deprecated). Read the response message, since it names the problem. These rejections happen before the rule's organization is confirmed, so the Claude Console's authentication history has no entry for them.

**`401 authentication_error` with no history entry.** Usually Anthropic did not recognize the `federation_rule_id`. A nonexistent rule, an archived rule and a rule that the JWT is not authorized for share a single error, which prevents enumeration. Verify the ID in the Claude Console and check that the rule has not been archived.

**`403` from a Claude API request.** Here the exchange has already succeeded. The minted token's scope does not grant access to the endpoint being called, so review the federation rule's `oauth_scope`.